**Q: New to Claude Managed Agents. My writer agent should work only from what another agent hands it. Can I stop it from using the web tools?**

Yes. Give it the `agent_toolset_20260401` toolset and switch off both web tools, `web_search` and `web_fetch`, with `"enabled": False` in the toolset's `configs` list. A lesson writer set up this way stays grounded in a researcher agent's vetted findings instead of whatever a fresh search returns. In the Python SDK, with the Managed Agents beta header:

```python
import anthropic

client = anthropic.Anthropic()
lesson_writer = client.beta.agents.create(
    name="lesson_writer",
    model={"id": "claude-sonnet-5-5"},
    system="You write middle school lesson plans.",
    tools=[
        {
            "type": "agent_toolset_20260401",
            "configs": [
                {"name": "web_search", "enabled": False},
                {"name": "web_fetch", "enabled": False},
            ],
        }
    ],
    betas=["managed-agents-2026-04-01"],
)
```